**Q: For cloud recording with the Zoom Video SDK for Linux, I believe I'm supposed to check permission before I start, not just call start. Correct?**

Correct. The cloud recording pattern in the Zoom plugin's Video SDK for Linux guide puts a permission check between getting the helper and starting. First obtain the `IZoomVideoSDKRecordingHelper` from the SDK object with `getRecordingHelper()`. Next call `canStartRecording()` and confirm that it returns `ZoomVideoSDKErrors_Success`. Only then call `startCloudRecording()`.

```cpp
IZoomVideoSDKRecordingHelper* rec = sdk->getRecordingHelper();

if (rec->canStartRecording() == ZoomVideoSDKErrors_Success) {
    rec->startCloudRecording();
}
```

In this code, `sdk` is the `IZoomVideoSDK*` created by `CreateZoomVideoSDKObj()`. Recording status is reported afterwards through the delegate callback `onCloudRecordingStatus`.